A build engineer knows things the code cannot show: the team tried this migration once before, one folder is off limits, and other teams' applications call into this code. He worries a generated plan will ignore all that. The modernize-brief command of the code-modernization plugin reads `PREFLIGHT.md`, if it exists, because it holds two things nothing else has.

The first is the human's answers to preflight Check 0: scope, local build and test, bespoke build infrastructure, prior attempts, and what is off limits. The second is the Check 6 scope boundary, which records whether the codebase being modernized is a slice of a larger one and what outside it depends on code inside it.

Both constrain the Modernization Brief more than anything derivable from the code. Claude is told never to override a human's answer with a guess.